**Writing a runbook. Which error codes on a Claude message thread follow-up mean "start over with the full conversation"?**

For message threads (beta `message-threads-2026-08-12` on the Messages API), three values of `error.details.error_code` on a continue request call for a replay:

- `thread_not_found`
- `thread_already_continued`
- `thread_continue_in_flight`

A replay sends the whole conversation, from the copy your application keeps, in a new thread with `thread={"type": "create"}`.

Add one exception to the runbook. If the code is `thread_not_found` and the last reply itself came from a replay, don't replay again. Turn threading off for that conversation and send the turn without `thread`. The exception applies only to `thread_not_found`; the other two codes lead to a replay either way.